The `tax-prep` skill, part of Anthropic's small-business plugin, directs Claude never to hide an assumption behind a tax figure. It names four kinds to disclose: the tax bracket, the business type, excluded state taxes, and deductions not applied. All of them are to be listed, in the skill's words, "so the accountant has the levers," meaning the inputs the accountant can adjust when reviewing the number.